# Code review: managed marketplace settings for a mixed Claude Code fleet

The change under review adds two plugin marketplaces to an organization's managed settings. Some machines run Claude Code versions older than v2.1.232.

```json
{
  "extraKnownMarketplaces": {
    "acme-tools": {
      "source": { "source": "github", "repo": "acme-corp/claude-plugins" }
    }
  },
  "additionalMarketplaces": {
    "security-plugins": {
      "source": { "source": "git", "url": "https://git.example.com/security/plugins.git" }
    }
  }
}
```

**Blocking: two spellings of one key.** `additionalMarketplaces` is an alias of `extraKnownMarketplaces`. When a single file holds both, the canonical value wins and the alias is ignored, so `security-plugins` would not be registered from this file.

**Blocking: the alias is wrong for this fleet.** From v2.1.232, Claude Code reads the alias exactly as it reads the canonical key in any file that accepts that key, but older clients skip it. The same applies to `allowedMarketplaces`, the alias of `strictKnownMarketplaces`. Claude Code may also rewrite `additionalMarketplaces` to the canonical name when it updates a file. Use the canonical spelling here.

**Question: should these update in the background?** Third-party marketplaces default to `autoUpdate` of `false`, unlike `claude-plugins-official` and most other official Anthropic marketplaces, which default to `true`. Setting it to `true` covers the marketplace and its installed plugins.

**Approved as written:** the nesting, with an outer `source` object and an inner `source` string giving the type.

Suggested revision, with updates on for `acme-tools` only:

```json
{
  "extraKnownMarketplaces": {
    "acme-tools": {
      "source": { "source": "github", "repo": "acme-corp/claude-plugins" },
      "autoUpdate": true
    },
    "security-plugins": {
      "source": { "source": "git", "url": "https://git.example.com/security/plugins.git" }
    }
  }
}
```